**HIPAA status of Managed Agents and its sub-features**

*Is HIPAA eligibility decided feature by feature within Claude Managed Agents? For instance, could the live text previews have a different status from the rest? And which endpoints does it cover?*

One status covers everything: Claude Managed Agents is not eligible for HIPAA, and that holds for all of its sub-features. Event deltas, the beta feature that previews response text while it is generated, are no exception. Managed Agents is also not eligible for zero data retention (ZDR), apart from self-hosted Managed Agents under Legacy ZDR. This data handling status applies to three endpoints:

- `/v1/agents`
- `/v1/sessions`
- `/v1/environments`

The streams that deliver event deltas have paths under `/v1/sessions`.